A genealogy app has an agent assemble a family timeline and a list of surnames as two documents. Its developer has been scraping the agent's chat replies to rebuild them, although the agent saved both to disk during the run.

Claude Managed Agents makes files written to `/mnt/session/outputs/` during a session retrievable in two steps. First, `GET /v1/files?scope_id=$SESSION_ID` lists the files associated with that session. Then `GET /v1/files/$FILE_ID/content` downloads one file, so the app calls it once for the timeline and once for the surnames.

```bash
curl "https://api.anthropic.com/v1/files?scope_id=$SESSION_ID" \
  -H "x-api-key: $ANTHROPIC_API_KEY" \
  -H "anthropic-version: 2026-10-21" \
  -H "anthropic-beta: managed-agents-2026-04-01"

curl "https://api.anthropic.com/v1/files/$FILE_ID/content" \
  -H "x-api-key: $ANTHROPIC_API_KEY" \
  -H "anthropic-version: 2026-10-21" \
  -o downloaded_file.txt
```

Of these two cURL requests, the listing carries the Managed Agents beta header and the download goes without it.